**Q: Half our datasets in DataHub have no owner or description, and our tags are a mess. Is there anything in the DataHub Skills plugin that can actually change that information, and what kinds can it handle?**

The skill for this is `datahub-enrich`, included in the DataHub Skills plugin in the Claude marketplace. Its listing says to use it when a user wants to add or update metadata in DataHub. The kinds of metadata it names include descriptions, tags, glossary terms, ownership, deprecation, domains, data products, structured properties and documents. Filling in missing owners and descriptions and updating tags all fall within that list.